Other MCP (Model Context Protocol) commands became the favored route in Claude Code when the MCP wizard interface was deprecated. The release that did this was version 0.2.108, which also let users steer Claude in real time and brought two new timeout environment variables for bash. Their names are `BASH_DEFAULT_TIMEOUT_MS` and `BASH_MAX_TIMEOUT_MS`.